Among its quality standards, the policy-monitor skill of the privacy-legal plugin (anthropics/claude-for-legal) says that suggested privacy policy language should not make commitments the team can't keep. Its example is not drafting "we will never share location data" if the architecture has that data flowing to an analytics vendor. The standards also call for flagging where a broader change in policy position might be needed, rather than just adding a sentence.